**How to request a social studies lesson from `k12-lesson-plan-creation`**

`k12-lesson-plan-creation` is a lesson-planning skill published in the anthropics/k12-teacher-skills repository. Its social studies guidance tells Claude to ask for missing inputs before generating anything, so a complete request saves a round of questions.

1. **Name the state.** It is required, since social studies standards are state-specific. Claude is told to ask when the state is neither named nor inferrable.
2. **Give the grade band:** K–2, 3–5, 6–8 or 9–12.
3. **State the topic or era,** for example "Reconstruction" or "ancient Rome".
4. **Add a standard or focus skill if you have one.** This is optional; causation and sourcing are examples.
5. **Supply a compelling question, or leave it out.** This is a question that could anchor a multi-day unit, and the skill has Claude draft one when the teacher gives none.

A drafted question has four tests to pass. It must be genuinely contestable rather than a yes/no or factual lookup, civically or humanly resonant, answerable through historical evidence, and suited in complexity to the grade band. The skill's examples run from "Why do people move to new places?" for K–2 to "Did Reconstruction succeed or fail — and for whom?" for 9–12.

Three topics are out of scope, and Claude is instructed not to ask about them: Taking Informed Action, multi-discipline integration and curriculum context.

Standards grounding depends on a connector. With the Learning Commons Knowledge Graph connected, which gives Claude access to academic standards, the skill uses the Social Studies part of `references/learning-commons-kg.md`. Without it, the skill has Claude work from best knowledge and add a disclaimer footer.